A tester at an online bookstore is writing cases for a new support integration built on Zoom Contact Center. He wants a list of the changes a customer conversation can go through, so that none of them is left unchecked.

The `build-zoom-contact-center-app` skill, found in the partner-built Zoom plugin in the anthropics/knowledge-work-plugins repository, covers this in the sixth step of its lifecycle pattern. An integration handles four engagement state changes: `start`, `hold`, `resume` and `end`. The same step also tells the integration to handle context switching.

That gives the tester five items: one case for each of the four state changes and one for a context switch. In the skill's sequence this handling comes after the flow has started and before the final step, which ends the flow and releases resources.